**Q: We don't have a lawyer lined up. Where does the claude-for-legal vendor review suggest finding one?**

The `/vendor-ai-review` skill in Anthropic's ai-governance-legal plugin points non-lawyers to their professional regulator's referral service, which it calls the fastest starting point for finding an attorney, solicitor, barrister or other authorised legal professional. It names the state bar in the US, the SRA or Bar Standards Board in England & Wales, and the Law Society in Scotland, Northern Ireland, Ireland, Canada or Australia. Elsewhere, it says to use your jurisdiction's equivalent. The pointer appears in the message shown to a non-lawyer before Claude recommends signing a vendor AI agreement.